A status of **Not approved** or **Test link only** on a connector that had an open review request can signal a cancellation. In sign-up from your connector, the beta feature behind Claude's **Continue with Claude** dialog box, one possible cause is a change to the OAuth app that started an app review. Such a review cancels the open connector request and returns its connectors to one of those statuses. The fix is to request the connector review again once the app's review is over.